**Telling Claude Code about a repository's conventions**

When Claude Code should know how a codebase is structured, which commands are commonly run in it and what conventions it follows, write that down once as project-specific instructions. These are put into Claude's context when a session starts. The file that carries them is the project's `CLAUDE.md`, which governs how Claude approaches work in that one repository.